Does switching away from a current Claude Opus model mean accepting a smaller context window? Not when the destination is a current Sonnet model, because the Opus limits of 1M context tokens and 128K output tokens apply there too. Four Active models qualify: Claude Sonnet 5.6 (`claude-sonnet-5-6`), Claude Sonnet 5.5 (`claude-sonnet-5-5`), Claude Sonnet 5 (`claude-sonnet-5`) and Claude Sonnet 4.6 (`claude-sonnet-4-6`).